**How to connect GitHub so that ultrareview can review a pull request**

Ultrareview, the Claude Code review that runs in a cloud session, accepts a pull request number: `/code-review ultra 1234` in a session, or `claude ultrareview 1234` as a subcommand. The cloud side clones the repository with the GitHub account connected to your Claude account. When no account is connected, or an earlier connection expired, Claude Code refuses the launch:

```text
Ultrareview clones <owner>/<repo> in the cloud with the GitHub account connected to your Claude account, and none is connected (or the connection expired). To fix: run /web-setup to reuse your GitHub CLI login, or connect an account at https://claude.ai/connect-github — then re-run /code-review ultra 1234 (allow a minute after connecting).
```

1. Pick a way to connect. The `/web-setup` command links your existing GitHub CLI login to your Claude account. The page at https://claude.ai/connect-github connects an account from the web.
2. Use the web page if `/web-setup` isn't available in your session. In that case the message names only the claude.ai link.
3. Wait a minute after connecting.
4. Run `/code-review ultra 1234` again.

The refused attempt used none of your free runs and billed no usage credits. The refusal comes from a check that Claude Code makes with the server before it creates the cloud session, asking whether the connected account can reach the pull request's repository. Versions before v2.1.248 didn't make that check before launch, either for a missing connection or for an account without read access to the repository.